User input should always be validated before it goes into a plugin settings file, according to an example command that Anthropic publishes for Claude Code plugin developers. Free-text fields are to be sanitized, and paths are to be checked so that they hold no traversal attempts. Numeric fields must be confirmed as numbers, and the selected validation mode must be a valid one. These four checks appear under "Implementation Notes" at the end of `create-settings-command.md`, in the plugin-dev toolkit of the claude-plugins-official repository.